**Background session in Claude Code: how do I kill it, and will I lose my work?**

Run `/stop`. It stops the background session that your terminal is attached to, or the session you send it to as a peek reply. Stopping keeps the transcript and any worktree that the session was using, so neither is discarded.

Check that stopping is what you want, though. If you only need to step away and let the session carry on, `/stop` is the wrong command. Use `/exit` or press `←` instead; either one detaches you from the background session without stopping it.